**Q: Honestly, I wonder whether all the analysis in AI Fluency for Creative Work changed anything for me. Does the course ever have you check that?**

It does, in the reflection for the lesson "Putting It All Together" on Claude Academy. After you assemble your personal AI use policy, the reflection asks which single decision in it would have been different, or absent, without the analysis behind it. The analysis in question is the flow from articulating your practice, through examining your work with the course's lenses, to applying Delegation and Diligence. The prompt asks for one decision only.